`.allowing([...])` and `.blocking([...])` are the two forms of the `domains` filter in Claude for Foundation Models, the beta Swift package for Claude on Apple platforms. The filter is an optional argument of `.webSearch` and of `.webFetch`, two server tools that run on Anthropic's infrastructure, and it takes one form or the other. Both tools have a second optional argument, `maxUses`:

```swift
let model = ClaudeLanguageModel(
  name: .sonnet5,
  auth: auth,
  serverTools: [.webSearch(maxUses: 5)]
)
```